**`transaction_id` as the key for tracing a fraud-review case**

`transaction_id` ties one case together across MongoDB Atlas collections in the Claude Cookbook fraud-review example for Claude Managed Agents. It finds `lane` and `status` in `transactions` (`coll` below), `decision`, `reviewed_by` and `confidence_score` in `transaction_decisions`, and the `audit_events` sorted by `timestamp`. The receipt in `mandate_receipts` is looked up by the transaction's `mandate_id` instead. `run_start` is the time captured when the run began, and `{"$gte": run_start}` limits the decision and audit queries to that run. In Python with `pymongo`:

```python
case = "txn-review-struct"
txn = coll.find_one({"transaction_id": case}, {"_id": 0, "embedding": 0})
decision = db["transaction_decisions"].find_one(
    {"transaction_id": case, "created_at": {"$gte": run_start}}, {"_id": 0}
)
audit = (
    db["audit_events"]
    .find({"transaction_id": case, "timestamp": {"$gte": run_start}}, {"_id": 0})
    .sort("timestamp", 1)
)
```